**How do I tell if Claude Code actually installed on Windows? I'm in PowerShell and `claude` isn't recognized.**

Check whether the program file exists before you touch anything else. The Claude Code native installer places it at `%USERPROFILE%\.local\bin\claude.exe`, and this PowerShell command tests for it:

```powershell
Test-Path "$env:USERPROFILE\.local\bin\claude.exe"
```

`True` means the native install is there, so your next step is checking whether its folder is in PATH, the list of directories your shell searches for programs. `False` means there is no native install. In that case, install Claude Code, unless you already installed it another way, such as with npm or WinGet. If you did use one of those, check for conflicting installations instead.